`design_project_sharing_updated` is the Compliance API activity type for a change to a Claude Design project's link-sharing settings. Those settings determine who the project's link works for and what people who open the project through the link may do. Access granted to individual members is not part of this type. The feed at `GET /v1/compliance/activities` reports that separately, under `design_project_member_added` (access granted), `design_project_member_removed` (access revoked) and `design_project_member_role_updated` (role changed).